**Q: I want everything attached to one Zoom meeting, like its summary and whiteboards. Which Zoom MCP tool does that, and what kind of ID does it want?**

That is `get_meeting_assets` on the main Zoom MCP server bundled with the Zoom plugin for Claude. The plugin's tool reference calls it a read-only meeting asset hub: it retrieves a specific meeting's summary, recording, whiteboards, Zoom Docs and related artifacts, under the verified scope `meeting:read:assets`.

Its required parameter is the string `meetingId`, which holds either a numeric meeting number or a UUID. The schema prefers the UUID when one is available. One caution applies to UUID-style values: they may require double encoding when they contain `/` or `//`.